An archived scheduled deployment in Claude Managed Agents (beta) has reached a terminal state. The cron schedule on which it started agent sessions has ended, and the deployment can no longer be modified. The Python SDK performs the operation with:

```python
client.beta.deployments.archive(deployment.id)
```

Pause differs on exactly this point. It suppresses scheduled triggers but can be undone by unpausing, which makes it the right operation when the schedule is meant to resume later.